Twenty engineers have used Claude Code for weeks, but when their IT administrator opens the Claude Code dashboard in the Claude Console, the per-user team insights table says "No team members found."

The **Allow Claude Code metrics logging** setting may be off. The same cause can make the Claude Code Analytics API, which serves daily per-user metrics, return no records. An Admin or Owner needs to open the Console page titled **Data privacy** or **Data controls** and check the setting. If it's off, they turn it on and then allow two days for Claude Code to start reporting usage.

One warning comes before that step: an organization that uses Zero Data Retention should check how metrics logging affects it before turning the setting on.